**Q: ack, heartbeat, stop on environment work items: same return type for all three?**

No, `heartbeat` is the odd one out. All three are beta methods on `client.beta.environments.work` in the Anthropic Python SDK, and each sends a POST to a suffix of `/v1/environments/{environment_id}/work/{work_id}`:

- `ack(work_id, *, environment_id)` posts to `/ack` and returns `BetaSelfHostedWork`.
- `stop(work_id, *, environment_id, **params)` posts to `/stop` and also returns `BetaSelfHostedWork`.
- `heartbeat(work_id, *, environment_id, **params)` posts to `/heartbeat` and returns `BetaSelfHostedWorkHeartbeatResponse`.

The signatures differ slightly as well: `ack` has no `**params`, while the other two do. In each call the work ID comes first and `environment_id` must be passed by keyword.

```python
client.beta.environments.work.ack(work_id, environment_id=environment_id)
beat = client.beta.environments.work.heartbeat(work_id, environment_id=environment_id)
```